**Downgrading a repository from write access to read-only**

A Claude Tag Bundle has write access to `acme/api` and `acme/infra`, has no read-only entries, and should only read `acme/infra` from now on. Sending the read-only list alone is refused, because the new entry covers a repository that the Bundle holds in its write access list. Send the two lists together:

```json
{
  "repositories": ["acme/api"],
  "read_only_repositories": ["acme/infra"]
}
```

This body goes to Update Bundle Repositories in the Claude Tag API, a beta that is available to Claude Enterprise organizations only.